**People keep mentioning a "beta header" for Managed Agents. What is that for, and can I skip it?**

It can't be skipped: Claude Managed Agents requires the beta header `managed-agents-2026-04-01`. Beta headers on Claude Platform give you access to experimental features and new model capabilities before they become part of the standard API. Managed Agents is such a feature, with beta status on both the Claude API and Claude Platform on AWS. The requirement matters when you move from the Claude Console's visual agent builder to running the agent from your own code with the API. Use the value exactly as written, including the full `2026-04-01` date suffix.